`KEEP_ALIVE_REQ` and `KEEP_ALIVE_RESP` are the two heartbeat messages in the Zoom RTMS enum `RTMS_MESSAGE_TYPE`. The RTMS data-types reference in the partner-built Zoom plugin for Claude lists `KEEP_ALIVE_REQ` as value 12, a heartbeat ping sent from server to client. It lists `KEEP_ALIVE_RESP` as value 13, a heartbeat pong sent from client to server. The server therefore starts each exchange, and the client's part is to reply.